A Claude model that accepts only web search, one that accepts only code execution, and one that accepts both all produce the same `true` in the Models API's overall server-tool flag. Web fetch has no effect on that value, because the capability leaves out server tools other than those two. A developer checking for web fetch needs another way to confirm it, since the flag, `server_tools.supported`, can't answer that question.